A hiking-trail app calls Claude directly and is adding traffic through AWS. The developer's review tool has one function that extracts "who sent this" from messages Anthropic flags, and she wonders whether it will carry over unchanged.

It needs a branch per platform. The beta Safety Cases API returns the flagged messages listed in a Safety Case, the record Anthropic sends for investigation, and puts the recorded sender in `actor`. On Claude Platform, `actor` is a `user_actor`, an `api_actor`, or a `service_account_actor`, depending on the credential. On Claude Platform on AWS and on Claude Models on Google Cloud (Anthropic managed), it is a `federated_actor` that names the cloud caller.

Anthropic records at most one sender per message, so the function never handles a list. It does have to handle `null`, which means no sender was recorded, and accept `actor` types added later.